Kwame is debugging an agent that checks a game studio's build scripts. His logs contain entries labeled as coming from the user, filled with command output that nobody typed. He also wonders whether his code is supposed to run the requested commands and pass the output back.

With the Claude Agent SDK for Python or TypeScript, it is not. The SDK runs each tool that Claude requests, collects the results and feeds each set back to Claude for its next decision. After a tool executes, the SDK yields a `UserMessage` holding the tool output. If Claude calls `Bash` to run `npm test`, the stream shows an `AssistantMessage` with the call and then a `UserMessage` with the test output. Kwame can log those messages to see what Claude received. `UserMessage` is also emitted for any user inputs streamed mid-loop.